Two developers at a mapping startup compare notes. On Sven's machine, lowering Claude's reasoning level switches off its workflow orchestration, while on Mei's it stays on. Sven hasn't updated Claude Code in a while.

The feature is ultracode, the Claude Code setting that has Claude orchestrate dynamic workflows for substantive tasks. Before Claude Code v2.1.284, it was tied to `xhigh` effort in three ways:

* Turning on ultracode set the session to `xhigh` effort.
* Picking another effort level turned ultracode off.
* An effort cap below `xhigh` made ultracode unavailable.

Sven is seeing the second behavior. Keeping ultracode on at levels other than `xhigh` requires v2.1.284 or later, as do `/effort ultracode off` and the **Ultracode** toggle in the `/effort` slider.